Opus support for threshold compaction on Microsoft Foundry (hosted on Azure) extends to Claude Opus 5.5, Claude Opus 5 and Claude Opus 4.8. Claude Opus 5.6, Claude Opus 4.7 and Claude Opus 4.6 are absent from that variant's list. Microsoft Foundry (hosted on Anthropic) lists all six. Threshold compaction, available in beta through the Messages API, has the API summarize older context once a token threshold is reached.